**Putting bounds on an overnight job**

A solo founder, Beatriz, leaves a Python agent running at night to clean up her test suite. She wrapped it in a homemade counter that kills the script after a set number of messages, and she wants something tidier.

The Python Agent SDK's configuration dataclass, `ClaudeAgentOptions`, has fields for limits and model choice. `max_turns` is an integer giving the maximum number of agentic turns, and `max_budget_usd` is a float budget in US dollars. Alongside them sit `task_budget`, `model`, `fallback_model`, `betas`, `thinking`, `effort` and `output_format`. All of these default to `None` except `betas`, which defaults to an empty list. Neither `max_turns` nor `max_budget_usd` has a value until she supplies one.

```python
import asyncio
from claude_agent_sdk import query, ClaudeAgentOptions


async def main():
    options = ClaudeAgentOptions(max_turns=20, max_budget_usd=2.0)
    async for message in query(prompt="Fix the failing tests", options=options):
        print(message)


asyncio.run(main())
```